A live progress panel in a genealogy app occasionally skips the first steps that its research agent takes. The Ruby code sends the user's request, does a little bookkeeping, and only then starts listening. The order explains the gap: the event stream of a Claude Managed Agents session delivers only events that occur after the stream opens. The fix is the stream-first pattern, in which the stream is opened before the message goes out.

```ruby
stream = client.beta.sessions.events.stream_events(session.id)

client.beta.sessions.events.send_(
  session.id,
  events: [{
    type: "user.message",
    content: [{type: "text", text: "Merge the duplicate family records"}]
  }]
)
```

Iterating with `stream.each` then starts from a stream that was already open when the request was sent. When reconnecting partway through a session, the app opens the stream, lists earlier events with `client.beta.sessions.events.list(session.id)`, and skips live events whose IDs it has already seen.